The triggers of `CHAIN-BREAK`, the `!` chain line of `prefix_diff.py`, include one that involves summaries. The Python script diffs each captured Claude API request against the next to find edits that invalidate replayed reasoning on models with preserved thinking, such as Claude Fable 5.2. Besides firing for a `thinking` block removed from the middle of the sequence or for a reorder, the line fires when summarized messages remain in the request instead of being removed. In every case it is a break that counts in the exit status.